Local (stdio) MCP server connections in Claude Code changed in version 2.1.292 to negotiate protocol version 2026-07-28 by default. The default holds on every install, including Bedrock, Vertex and Foundry, and `MCP_PROTOCOL_NEGOTIATION=legacy` opts out. Startup also improved for servers that ignore the newer protocol check: after one slow connect they are remembered for 7 days and connected the older way without the wait.